**Moving the API moved a webpage too**

So that a timetable app could call it, a ferry operator's developer changed the address of his self-hosted Claude Managed Agents server with `server.addr`. The next day, a colleague opened that address in a browser and saw a page that nobody had meant to publish.

That page is the console, a webpage that the server serves by default. It has no separate port and uses the same address and port as API requests (`127.0.0.1:8400` unless changed), so it follows the API wherever the API listens.

Loading the page takes no credential for anyone who can reach the address. Doing anything in the console requires a sign-in through the operator's identity provider, so the colleague could open the page but not act without signing in. If the team works only through the API, it can turn the console off, and the server stops serving it.